Choosing a model for a multiagent session, in which every agent works in a thread of its own, starts with the list of supported IDs. From the 5 series you can pick `claude-fable-5-2`, `claude-mythos-5-2`, `claude-fable-5-1`, `claude-mythos-5-1`, `claude-fable-5`, `claude-mythos-5`, `claude-opus-5-6`, `claude-opus-5-5`, `claude-opus-5`, `claude-sonnet-5-6`, `claude-sonnet-5-5`, `claude-sonnet-5` or `claude-haiku-5-5`. The 4 series offers `claude-opus-4-8`, `claude-opus-4-7`, `claude-opus-4-6`, `claude-sonnet-4-6`, `claude-opus-4-5-20251101` and `claude-haiku-4-5-20251001`, and `claude-mythos-preview` is available too. These are the supported models of Claude Managed Agents and its session threads, a beta feature.